`ResultsStreaming`, and not `Results`, is the name to type when C# code fetches the output of a Claude message batch. The Anthropic C# SDK defines no `Results` method on `client.Messages.Batches`, although calling one is a common slip. `ResultsStreaming` takes the batch's `ID` as its argument and yields result items, which can come back in any order.

```csharp
await foreach (var item in client.Messages.Batches.ResultsStreaming(batch.ID))
{
    Console.WriteLine(item.CustomID);
}
```

In this snippet, `client` is an `AnthropicClient` and `batch` is a batch that has ended.